ZDR, short for zero data retention, is not available for Agent Skills. The feature, which lets Claude use packaged instructions, metadata and optional resources, is marked not eligible for ZDR, and Skill data is retained according to standard policy. Eligibility is separate from release status: Agent Skills is a stable feature on Claude Platform.